A hobbyist genealogy site lets an agent trace family lines through public records, and some searches wander for hours. Its developer wrote a watchdog script that tallies token counts and kills the run past a guessed dollar figure.

Claude Managed Agents has this built in as a session budget, an optional hard spend ceiling that is set when the session is created. The platform continuously prices everything the session consumes at public list rates, a total called the session's list cost, and stops issuing new model requests once that total reaches the cap. In Python:

```python
session = client.beta.sessions.create(
    agent=AGENT_ID,
    environment_id=ENVIRONMENT_ID,
    budget={
        "type": "limit",
        "max_list_cost": {"amount": "800", "currency": "USD"},  # cents: $8.00
    },
)
```

The amount is in cents. This differs from `task_budget` on the Messages API, which is advisory and counted in tokens. A session budget is denominated in dollars and enforced by the platform.